# Deciding whether to create a thread helper with `continue_unthreaded`

The SDK helper for message threads (a beta Messages API feature that holds a conversation on the server for a short time) has a setting for cases where a thread can't be used. In Python (`anthropic` 2.2.0 or later) it looks like this:

```python
thread = client.beta.messages.thread(
    model="claude-opus-5-6",
    max_tokens=16000,
    system="You are a support agent for Acme. Keep replies short.",
    unsupported_request_behavior="continue_unthreaded",
)
```

TypeScript (`@anthropic-ai/sdk` 1.2.0 or later) spells it `unsupportedRequestBehavior: "continue_unthreaded"`. Two situations depend on the choice.

**The API returns `thread_unsupported_request`.** Left at the default, the helper passes this error to your code. With `continue_unthreaded`, it sends the same turn without the `thread` field and omits the field on all later turns.

**The conversation can't be stored.** A replay means sending the full conversation in a new create request. If the continue request immediately after a replay fails with `thread_not_found` again, the API is unable to store this conversation. With the setting, the helper drops `thread` for that turn and the rest. Without it, every turn becomes a full replay.

Choose `continue_unthreaded` when the conversation should carry on whether or not a thread is available. Keep the default when your code should see `thread_unsupported_request` and decide for itself. The helper also lets `thread_fingerprint_mismatch` reach your code by default; that 400 error reports that a fixed field, such as `model`, changed between requests.

The beta tool runner has already made this choice. In SDK releases that include the helper, on platforms that support threads, it runs on a thread by default, and that thread uses `continue_unthreaded`.